# Access Request: Admin Help Needed for Claude API Tracing

**Requested action.** Please add an OpenTelemetry destination for API tracing, the kind of tracing in which the Claude API emits the spans. A destination is added in the Claude Console or with the Admin API.

**Why this needs you.** API tracing requires the Admin permission, and combining it with SDK tracing does not remove that requirement. Our developers do not hold it.

**What we already did.** SDK tracing, where the Anthropic SDK emits the spans, has no permission requirement and is set up in code. We installed the SDK in the order-support service and registered a tracer provider there.

**The gap.** Our reporting service calls Claude through the OpenAI SDK. SDK tracing only covers clients built on the Anthropic SDK, so the reporting traffic is untraced. API tracing covers any client, the OpenAI SDK included.

**Platform check.**

| Platform | OpenTelemetry feature status | Listed for API tracing |
| --- | --- | --- |
| Claude API | stable | yes |
| Claude Platform on AWS | stable | yes |
| Claude Models on Google Cloud (Anthropic managed) | stable | yes |
| Amazon Bedrock | stable | no |
| Amazon Bedrock (bedrock-runtime) | stable | no |
| Claude Models on Google Cloud (Google managed) | stable | no |
| Microsoft Foundry | stable | no |

The three "yes" rows apply to API tracing alone and to API tracing combined with SDK tracing. Both of our services call the Claude API, so this request falls within them. A prototype on Microsoft Foundry is excluded from the request because that platform is not listed for API tracing.